Where do credentials live in a Kubernetes install of self-hosted Claude Managed Agents that dates from release 0.15.0 or earlier and keeps its names with `earlierNames: true`? The inference provider's credential is in the Secret `cma-onprem-upstream`, the database password is in `cma-onprem-db`, and the server API key and encryption key are together in `cma-onprem-server`. A documented command refers to these three, in the same order, as `cma-server-upstream`, `cma-server-db`, and `cma-server-keys`, so substitute your own names when running it.